**What triggers `body_mismatch` and how to clear it**

`body_mismatch` means that a fallback credit retry (Claude Platform, beta) differs from the refused request in a field, a message or a beta. Betas count because both requests must send the same set, and a change of model doesn't justify adding or dropping one. To redeem within the token's 5 minutes, restore whatever differs, or leave out the assistant message that the retry added. The `server-side-fallback` and `fallback-credit` betas don't have to match between the two requests, but one of them must still be on the retry.